The Cafeteria connector for Claude can analyze brands or topics that a user names and set them side by side. For each one it gives mention counts, unique respondents, breakdowns by age, gender and state, and sample verbatim responses, meaning answers in the respondents' own words. The data comes from Cafeteria's research on young consumers, known as Gen Next, and is limited to what the user's organization has access to.